Keeping a record of what your application sent to Claude on Amazon Bedrock, and what Claude sent back, is possible with a service that Bedrock offers. Neither Anthropic nor AWS gains access to your content because you enabled it. The feature that captures these prompts and completions is called the invocation logging service.